API version `2026-10-21` added a placement rule for `document` blocks in the Claude Messages API. When a request puts a `document` block directly in a message whose role is `assistant`, the API rejects it with a 400 error. The rule applies to requests that send this header:

```
anthropic-version: 2026-10-21
```